**Q: What do I need set up before a Zoom RTMS bot will work?**

The partner-built Zoom plugin's RTMS (Real-Time Media Streams) bot guide, in Anthropic's anthropics/knowledge-work-plugins repository, gives this list of prerequisites:

- A Zoom app with RTMS features enabled.
- A webhook endpoint that uses HTTPS and is publicly accessible.
- Event subscriptions to `meeting.rtms_started` and `meeting.rtms_stopped`.
- The scopes `meeting:read:admin` and `meeting:write:admin` (if triggering via API).
- The RTMS SDK or a native WebSocket implementation.

Triggering via API means calling `POST /meetings/{meetingId}/rtms`; RTMS can also be started manually from the Zoom client. The webhook endpoint matters because Zoom sends the WebSocket URLs through `meeting.rtms_started`, and the guide says there is no polling fallback.